**Status 409 as the conflict signal**

HTTP 409 from the Claude Compliance API means the request was well-formed and authorized but clashes with the resource's current state. Its body uses `invalid_request_error`, the same `error.type` found on 400 responses, so the status code has to make the distinction. Resolve the conflict before retrying. In Python, the branch looks like this:

```python
def classify(status, body):
    if status == 409:
        return "state conflict"
    if body["error"]["type"] == "invalid_request_error":
        return "bad request"
    return "other"
```